**Q: Primary Owner here. An ex-employee's Claude artifact is still visible org-wide. How do I take it down?**

On Team and Enterprise plans, an Owner or Primary Owner can do this from the organization's settings:

1. Open Organization settings > Artifacts.
2. Find the artifact by name under Published artifacts.
3. In its menu, choose "Stop sharing with [organization name]" or "Delete."

This step is needed because artifacts shared with an organization stay shared after their creator leaves. If the artifact isn't in the list, it may be a legacy artifact, the kind that shows "Share & copy link" instead of "Share" on these plans. Legacy artifacts aren't listed under Published artifacts, and only their creator can unshare them.